To see how a company's risk factors changed over a year, compare Item 1A in its two latest 10-Ks, which are the first two items in the sorted list that `company.get_filings(form="10-K")` returns in `edgartools`. To look at insider activity, request Form 4 filings, which report insider transactions, by passing `form="4"` to the same method. Both recipes come from the Research Desk workshop's `edgartools-sec-data` skill in the anthropics/cwc-workshops repository.

```python
from edgar import Company

company = Company("NVDA")
company.get_filings(form="4")
```